**Walkthrough: one turn of a warehouse assistant on the Claude API**

A dispatcher asks, "Can order 4417 ship today?" The assistant has two user-defined tools, which are functions that the application describes to Claude and runs itself: `get_order` and `check_stock`.

*First response.* Claude answers with two `tool_use` blocks, one per tool. A `tool_use` block is Claude's request that the application run a named tool with the input that the block provides. A single response may carry several of these requests.

*Execution.* The application calls both functions with the inputs it received. `get_order` returns the order lines, while `check_stock` fails because the stock database refuses the connection.

*Reply.* The application builds one `tool_result` for each call. The first holds the order lines. The second reports the failure with this flag:

```json
"is_error": true
```

Alongside the flag goes an informative message, such as "Stock database refused the connection; inventory counts are unavailable." Both results travel in a single `user` message, and the application sends that message only after it has handled every call in the response. It does not send the order lines first and the error in a separate message afterward.

*Continuation.* The application makes the next request so that the conversation goes on. Given a result flagged as an error, Claude typically acknowledges it and then either tries a different approach or asks for clarification; this tendency is described for Claude in general and not for one model version. Here it might ask the dispatcher whether a stock count is available some other way.

The same three duties apply whenever a response contains `tool_use`: execute the tool with the provided input, send back a `tool_result`, and continue the conversation.